**Does span wrapping work for `$client->beta` calls, or only Messages?**

*I assumed parent spans were a `messages->create()` thing. My PHP code talks to sessions through the beta namespace.*

Beta session calls in the Anthropic PHP SDK can be wrapped in your application's OpenTelemetry span too. This example sends a `user.message` event with one `text` content block to an existing `$session` while a span named `summarize_issues` is active:

```php
use OpenTelemetry\API\Globals;

$tracer = Globals::tracerProvider()->getTracer('my-service');
$span = $tracer->spanBuilder('summarize_issues')->startSpan();
$scope = $span->activate();

try {
    $client->beta->sessions->events->send(
        $session->id,
        events: [
            [
                'type' => 'user.message',
                'content' => [['type' => 'text', 'text' => 'Summarize the open issues']],
            ],
        ],
    );
} finally {
    $scope->detach();
    $span->end();
}
```

The session ID is the first argument, and the events follow as a named argument. Your span contains the SDK span for the `send` call, which contains the API span.